**I added an `owner/*` entry to a Claude Tag Bundle, and `repos_added` lists nothing. Did the change fail?**

An empty list is normal for this kind of change. When a Bundle change adds or removes an `owner/*` repository entry, the matching item in `github_access_changes` names no repositories as gaining or losing write access. That field belongs to the Activity Feed event `ccr_agent_proxy_profile_updated`.

The information is in `access_mode` and `previous_access_mode`, so compare those two fields. In either one, the value `all` stands for `owner/*`. If your request returned `503`, the feed might not match what was stored, so read the Bundle's repository lists to confirm. This is part of the beta Claude Tag API, available to Claude Enterprise organizations only.